Two teammates build a podcast show-notes generator. One copies a model ID from a friend's working project at another company, and the call comes back "not found." She checks the spelling three times and finds nothing wrong.

The Claude API returns 404 `not_found_error` in three situations: the endpoint is unknown, the model is not found, or the model is not available to the caller's organization. A correctly spelled ID can therefore still produce a 404. A nonexistent model and an unavailable model get the same response, with a message that starts with `model: <id>`.

Retrying won't help, since 404 is not retryable. She should confirm the endpoint path, then list the models that her own organization can use:

```
GET /v1/models
```

An exact ID from that list goes in the `model` parameter.